**`downloads.claude.ai` with the standard installer**

`downloads.claude.ai` supplies the VM workspace bundle and the Claude CLI binary at session start for Claude Desktop on third-party (3P) installed with the standard installer. It is the only Anthropic-operated egress left once six connections are off: crash, error, and performance reporting; product analytics; non-essential services (icons, artifact previews, MCP App widgets); auto-updates; the model catalog; and the Web Fetch domain check. This holds on a device that uses neither the Enterprise Admin Console nor the optional features. The inference provider is the only other required egress.